**What does the minimal setup look like for letting Claude call my tools automatically from PHP?**

Call `toolRunner` on `$client->beta->messages` with named arguments, then iterate the result. The tool runner is a beta feature of Anthropic's PHP SDK that runs tools when Claude calls them and manages the conversation state. The arguments are `maxTokens`, `messages`, `model` and `tools`:

```php
$client = new Client();

$runner = $client->beta->messages->toolRunner(
    maxTokens: 1024,
    messages: [
        ['role' => 'user', 'content' => 'Search for information about the climate of San Francisco.'],
    ],
    model: Model::CLAUDE_OPUS_5_6,
    tools: [$searchDocuments],
);

foreach ($runner as $message) {
    // inspect $message->content
}
```

`$searchDocuments` stands for a tool you defined earlier. Each pass of the `foreach` gives you one message, whose blocks are in `$message->content`.